A general counsel at a mid-sized manufacturer is overseeing her first internal investigation with new tooling, and she asks her team a timing question: at what point should anyone start producing the write-up?

The investigation-memo skill in Anthropic's `employment-legal` plugin (the Employment Counsel plugin in the claude-for-legal repository) names two moments for its use. The first comes when an investigation is far enough along to write the first memo cut. The second comes when new data has been added and the existing draft needs updating. The memo is built from the investigation log, so the skill works from what has been recorded there.

Her team would therefore run `/employment-legal:investigation-memo [matter name]` once the inquiry has reached the stage of a first draft, and run it again after a later interview or document has been added.